Checking the signature on an ID token from a Claude sign-in means answering two questions: which algorithm produced the signature, and which key did the signing? The token answers both in its own header. The algorithm appears under `alg`, and the key is named under `kid`. An app that verifies these tokens itself looks for a key matching both values. Signing in with Claude is a Beta Service, so its parameters and behavior can change.